A global or multi-region endpoint is required for teams that upgrade from `claude-opus-4-1`, `claude-opus-4-5` or `claude-opus-4-6` to Claude Opus 5.6 on Google's managed offering. If the application calls a regional endpoint, swapping in `claude-opus-5-6` is not sufficient, because those endpoints don't serve the new model. This condition applies to Claude Models on Google Cloud (Google managed).